**One of our members says she put her skill forward for the company-wide library. Is there any audit trail of that?**

Query the Compliance API activity feed at `GET /v1/compliance/activities` and look for the type `org_library_submission_created`. That activity records a member submitting one of their own skills or plugins for publication into the organization library. Four fields identify what was sent. `library_submission_id` identifies the submission itself. `source_kind` tells you whether the item went in as a "skill" or a "plugin" (the value can also be "unspecified"). `source_plugin_id` points to the member's own skill or plugin, and despite its name it covers skills too. `source_plugin_version_id` gives the exact version she submitted.